`workspace_id`, on a result item from the Claude API's legacy `GET /v1/organizations/cost_report` endpoint, holds the ID of the Workspace that the cost is associated with. It is `null` in two different situations: when the request doesn't group by workspace, and when the cost belongs to the default workspace. In a report grouped by `workspace_id`, a cost from a non-default Workspace shows an ID such as this one:

```json
{
  "workspace_id": "wrkspc_01AbCdEfGhJkLmNpQrStUvWx"
}
```